Lucía, a game developer, dictates long bug descriptions to Claude Code while leafing through printed design notes. Keeping a finger pressed on a key for a full minute ties up the hand she needs for the pages.

The `mode` field of Claude Code's `voice` setting decides how the dictation key works, and it has two values. With `"hold"`, you keep the key down while speaking and release it to stop. With `"tap"`, you tap once to begin recording and tap again to send. When `enabled` is `true` and `mode` is unset, Claude Code uses `"hold"`, which is the behavior Lucía has been getting.

Switching to tap frees her hand:

```json
{
  "voice": {
    "enabled": true,
    "mode": "tap"
  }
}
```

The object fits in any settings file, and dictation needs a claude.ai account.